# How to create a memory store on the Claude API, Claude Platform on AWS, or Google Cloud

A memory store holds an agent's memories and can be attached to a Managed Agents session. The creation endpoint, `POST /v1/memory_stores`, is in beta. Every request has to include `agent-memory-2026-07-22` or `managed-agents-2026-04-01` in `anthropic-beta`. The body needs a `name` and can also carry `description` and `metadata`. The host and authentication differ by platform.

**Claude API.** Post to `api.anthropic.com` and pass the API key as a bearer token.

```bash
curl https://api.anthropic.com/v1/memory_stores \
    -H 'Content-Type: application/json' \
    -H 'anthropic-version: 2026-10-21' \
    -H 'anthropic-beta: agent-memory-2026-07-22' \
    -H "Authorization: Bearer $ANTHROPIC_API_KEY" \
    -d '{"name": "project-notes"}'
```

**Claude Platform on AWS.** The region is part of the host name, and the request is signed with SigV4 using AWS credentials. A session token and the workspace ID travel as headers.

```bash
curl https://aws-external-anthropic.$AWS_REGION.api.aws/v1/memory_stores \
    -H 'Content-Type: application/json' \
    -H 'anthropic-version: 2026-10-21' \
    -H 'anthropic-beta: agent-memory-2026-07-22' \
    --aws-sigv4 "aws:amz:$AWS_REGION:aws-external-anthropic" \
    --user "$AWS_ACCESS_KEY_ID:$AWS_SECRET_ACCESS_KEY" \
    -H "x-amz-security-token: $AWS_SESSION_TOKEN" \
    -H "anthropic-workspace-id: $ANTHROPIC_AWS_WORKSPACE_ID" \
    -d '{"name": "project-notes"}'
```

**Google Cloud, Anthropic managed.** The project and workspace appear in the URL path under the `global` location, and the bearer token comes from `gcloud`.

```bash
curl https://claude.googleapis.com/v1/projects/$ANTHROPIC_GOOGLE_CLOUD_PROJECT/locations/global/workspaces/$ANTHROPIC_GOOGLE_CLOUD_WORKSPACE_ID/invoke/v1/memory_stores \
    -H 'Content-Type: application/json' \
    -H 'anthropic-version: 2026-10-21' \
    -H 'anthropic-beta: agent-memory-2026-07-22' \
    -H "Authorization: Bearer $(gcloud auth application-default print-access-token)" \
    -d '{"name": "project-notes"}'
```

All three commands send the same content type, version header, beta header and JSON body. The endpoint defines `anthropic-version` and `anthropic-workspace-id` as optional strings. Of the three commands, only the AWS one sends `anthropic-workspace-id`.